Preserving user data in a prior authorization review means that a waypoint file (such as `waypoints/assessment.json`) is never overwritten without a confirmation request or a backup. Such files are also checked for the expected structure before work proceeds. Missing optional data does not stop the review, which carries on with what is available and notes the limitations, and users are shown what is happening during MCP queries and data analysis. These instructions to Claude come from the prior-auth-review-skill in Anthropic's anthropics/healthcare repository.